`client.Messages.Batches.ResultsStreaming` accepts a batch ID and supplies that batch's results from the Claude Message Batches API. It is the results method of the Anthropic C# SDK. The SDK has no method called `Results`, so the full name with the `Streaming` suffix is the one to write when reading batch output in C#.

```csharp
await foreach (var item in client.Messages.Batches.ResultsStreaming(batch.ID))
{
    Console.WriteLine(item.CustomID);
}
```